**Q: What's the usual way to check that someone passed a sensible argument to my Claude Code plugin command?**

Test the argument against a regular expression in bash. The input validation pattern from the command-development skill, part of the plugin-dev plugin in anthropics/claude-plugins-official, looks like this:

```markdown
Validate input: !`echo "$1" | grep -E "^pattern$" && echo "OK" || echo "ERROR"`
```

The exclamation mark with backticks is the bash-execution syntax, and `$1` is the command's first positional argument. The line echoes `OK` when the argument matches and `ERROR` when it doesn't. Replace `pattern` with your own expression. The skill's example `commands/build-env.md` uses `^(dev|staging|prod)$` for an environment name and echoes `VALID` or `INVALID`.